Amara maintains an open-source library and wants to set Claude up with its GitHub repository. She is wary of setup commands that start changing a shared repository the moment they run, so she has been putting it off.

The Claude Code command for the setup is:

```
/install-github-app
```

Claude Code 2.1.327 (November 17, 2026) added a confirmation before `/install-github-app` changes a repository. On that version or later, Amara is asked first, and the change to her repository comes only after that confirmation step.

Because the confirmation arrived in 2.1.327, she should check her installed version before starting. Running `claude --version` in a terminal shows it. If the number is lower than 2.1.327, she can update first and then run `/install-github-app`.